**Q: Some of my colleagues doubt Claude Cowork is useful. Wasn't it a good demo that won over the doubters at Thomson Reuters?**

No. Anthropic's guide "Deploying Claude across your organization" reports that in the Thomson Reuters pilot the skeptics converted "not after a demo but after a couple hours of running real workflows." That pilot paired Claude Cowork with Claude Enterprise and covered teams that don't typically build software. In it, Thomson Reuters saw non-developers go further into automation and light prototyping with the documents and data they already used daily. By Anthropic's account, hands-on time with actual work is what changed minds there.